**Is there a way to hook my Cloudinary account's assets up to Claude?**

The Claude marketplace has a listing called Cloudinary Asset Management, found at claude.com/marketplace/plugins/cloudinary-asset-management. It presents the Cloudinary Asset Management MCP Server, and the page carries an "Add to Claude" link that opens in a new tab. According to the listing, the server is meant for managing Cloudinary assets, which covers uploading, organizing, searching and transforming images, videos and files. The page also names the server's tools individually, among them `upload-asset`, `search-assets` and `transform-asset`.